**Listing, ordering and paging Claude Academy enrollments**

An enrollment joins one member to one course on Claude Academy (academy.claude.com), the site where Anthropic offers courses on using Claude. Through the Admin API, a Claude Enterprise organization without HIPAA readiness enabled can list these records, so that its own systems can show who took each course and who completed it.

The Python SDK exposes the list as a method on the client:

```python
import anthropic

client = anthropic.Anthropic()

enrollments = client.organization.academy.enrollments.list(
    order_by="updated_at", order="asc", limit=1000
)
```

*Ordering.* Sorting by `updated_at` in ascending order puts the enrollment that changed longest ago first. The benefit arrives on the following run, which can begin at the last enrollment that was read.

*Paging.* The argument `limit=1000` is a page size and places no cap on the total. A `for` loop over `enrollments` fetches further pages on its own, so an organization with 2,500 enrollments sees all 2,500 in one loop.

*Response shape.* The response holds a `data` array and a `next_page` value. An empty `data` array means that no enrollments count toward the organization. Every item includes these fields:

- `type`, which is `academy_enrollment`, and `id`, such as `acen_01HXYZABCDEFGH`
- `actor`, which has a `type` and, for a `user_actor`, a `user_id` and an `email_address`
- `course_id`, such as `acco_tk9do23ky8ac`, and `course_title`, such as "Claude Code 101"
- `status`, which has a `type`; a completed example also shows `completed_at`
- `created_at`, `updated_at` and `badge_issued_at`